`AWS_BEARER_TOKEN_BEDROCK` is the environment variable that holds a bearer token for Amazon Bedrock, a credential used in place of AWS credentials. In Anthropic's Java SDK, `BedrockBackend.fromEnv()` picks up the token from that variable, and the resulting backend goes to the client builder for calls to Claude on the `bedrock-runtime` endpoint:

```java
import com.anthropic.bedrock.backends.BedrockBackend;
import com.anthropic.client.AnthropicClient;
import com.anthropic.client.okhttp.AnthropicOkHttpClient;

void main() {
    AnthropicClient client = AnthropicOkHttpClient.builder()
        .backend(BedrockBackend.fromEnv())
        .build();
}
```

The variable is optional. A token can also be supplied in code by using `BedrockBackend.builder().apiKey("your-bearer-token").region(Region.US_WEST_2).build()` as the backend.